# One grammar pipeline behind structured outputs and strict tool use

Claude offers two features built on a shared mechanism. Structured outputs apply a JSON schema to Claude's response. Strict tool use is switched on by marking tools with `strict: true`. Both pass through the same grammar pipeline, and this shared path is why one set of data retention terms describes them both.

Those terms concern zero data retention (ZDR), for which eligibility is qualified. For an application with `strict: true` tools, the practical reading has three parts. Its prompts and Claude's outputs are not stored. The schema is cached, and the cache lasts up to 24 hours since the schema was last used. Restrictions apply to Covered Models. A developer who already understands retention for structured outputs has nothing different to learn for strict tools.

Structured outputs itself is a stable feature, and it holds that status on seven platform offerings. The Claude API is one. On the AWS side there are Claude Platform on AWS, Amazon Bedrock and the bedrock-runtime variant of Amazon Bedrock. Claude Models on Google Cloud supports it in both the Anthropic managed and the Google managed form. Microsoft Foundry completes the set.

Model support for structured outputs reaches beyond the Opus, Sonnet and Haiku families. An application built on a Mythos model can use the feature with `claude-mythos-5-2`, `claude-mythos-5-1`, `claude-mythos-5` or `claude-mythos-preview`. One built on a Fable model can use it with `claude-fable-5-2`, `claude-fable-5-1` or `claude-fable-5`.